Two things an organization sets up in Claude Code are shielded from file writes by mods. One is the folder of any mod named in managed settings, which a mod installed by a person cannot write into. The other is the organization's saved settings, where file changes coming from a mod are turned down. Both refusals come from sec-default, one of the mods built into Claude Code.